**Printing memory types and paths from the root of a store**

A review script for Claude Managed Agents can begin with an inventory of a memory store, the beta collection of path-addressed documents that persists across sessions. This Python snippet prints the type and path of each item on the returned page:

```python
page = client.beta.memory_stores.memories.list(store.id, path_prefix="/")
for item in page.data:
    print(item.type, item.path)
```

The server decides the ordering and keeps it stable. The method behind the inventory is `client.beta.memory_stores.memories.list`.